`outputConfig: ['format' => ContactInfo::class]` is the argument to `$client->messages->create()` that requests JSON outputs, the structured outputs feature that sets Claude's response format, in the Claude PHP SDK. The named class implements `StructuredOutputModel` and uses `StructuredOutputModelTrait`. Afterwards, `parsedOutput()` gives a typed instance, or `null` or an error array if parsing fails.

```php
use Anthropic\Lib\Concerns\StructuredOutputModelTrait;
use Anthropic\Lib\Contracts\StructuredOutputModel;

class ContactInfo implements StructuredOutputModel
{
    use StructuredOutputModelTrait;

    public string $name;
    public string $email;
    public string $plan_interest;
    public bool $demo_requested;
}

$client = new Client();
$message = $client->messages->create(
    maxTokens: 1024,
    messages: [['role' => 'user', 'content' => 'Extract: John Smith (john@example.com) wants an Enterprise demo.']],
    model: 'claude-opus-5-6',
    outputConfig: ['format' => ContactInfo::class],
);
$contact = $message->parsedOutput();
```